**Q: Before my script signs someone out, should it check whether they're a primary owner anywhere across our linked organizations?**

That check isn't needed. The Claude Enterprise Admin API sign-out (`POST /v1/organizations/users/{user_id}/sign_out`, in beta) considers only the role that the member holds in the organization making the request. Suppose Tomás is primary owner of organization B and has the `user` role in organization A. A `write:members` key from A signs him out normally. B's key would get 400 `cannot_sign_out_primary_owner` for him, because he is the primary owner there. Keep in mind that sessions belong to the person's account, so A's request also ends the sessions he uses for B.